The sole engineer at a kayak-tour booking company is about to leave for a month. What worries him is GitHub replacing the keys that sign its workflow tokens while he is away, cutting the nightly job off from the Claude API until someone uploads new ones.

Workload Identity Federation (WIF) covers this when the federation issuer, the Anthropic resource that registers GitHub as a token issuer, uses discovery mode:

```json
{
  "name": "github-actions",
  "issuer_url": "https://token.actions.githubusercontent.com",
  "jwks": { "type": "discovery" }
}
```

Discovery mode is the right setting for GitHub Actions because GitHub publishes its OIDC discovery document and its JWKS, the set of signing keys, publicly. With the issuer registered this way, Anthropic refreshes the keys automatically when GitHub rotates them. The engineer only has to confirm that `jwks` is `{ "type": "discovery" }` on his issuer before he leaves.